A marina's dock-management assistant has a home-built tool that reassigns boat slips, with a non-default permission policy on it. The developer reads the tool list, appends a weather lookup, and sends the list back through a helper function that copies only certain keys.

Resending the whole list is correct. In Claude Managed Agents (beta), `tools`, `mcp_servers` and `skills` aren't merged on an agent update: the array in the request fully replaces the stored one. Sending only the weather tool would remove the slip tool, and an empty array or null empties the field altogether.

The helper function is the risk. Any update of an agent or a session has to include each custom tool's `permission_policy`. If that field is missing, the policy goes back to `always_allow`. Before sending tools that were read from the API, the developer should inspect the request and confirm that `permission_policy` is still on the slip tool.